cost-explorer-query is the skill in the Eon plugin for Claude that answers Eon customer questions about cloud-resource consumption. It can report how many GB/month, or how much in USD or credits, an account, project, or department spent on EC2, RDS, S3, Azure, or GCP storage. Questions can cover any time range.